When a Claude API call fails in a language-tutoring backend, the log line holds only the HTTP status, which gives the on-call developer little to work with.

The response body has more. The Claude API always sends errors as JSON, and the top-level `error` object always carries a `type` and a `message`. Beside it sits `request_id`, which helps with tracking and debugging.

```json
{
  "type": "error",
  "error": {
    "type": "not_found_error",
    "message": "The requested resource could not be found."
  },
  "request_id": "req_011CSHoEeqs5C35K2UUqR7Fy"
}
```

Logging `error.type`, `error.message` and `request_id` gives each failure a category, an explanation and an identifier. The parser should be tolerant. The API versioning policy allows values within these objects to expand and new `type` values to appear, so the backend needs a fallback branch for a `type` it hasn't seen.